**Q: How is Claude supposed to build its code search in the icd10-cm-skill?**

The icd10-cm-skill, from the healthcare plugin in Anthropic's anthropics/healthcare repository, tells Claude to call `search_codes`, the search tool of the ICD-10 Codes connector, with this parameter:

```
code_type="diagnosis"
```

The query combines two things. One is the clinical note's own wording for the condition. The other is the specificity decision that Claude made earlier, in Step 2, about how detailed a code the documentation supports. When that decision was "unspecified," the word "unspecified" goes into the search terms. A note that says only "asthma" with no severity, for instance, calls for an unspecified code, so the search would include both the note's word "asthma" and "unspecified."